**Briefing: evaluation in the skill-creator skill**

**Subject.** The `skill-creator` skill, from the skill-creator plugin in Anthropic's anthropics/claude-plugins-official repository, instructs Claude on helping users create skills and measure how well they perform. This briefing covers its guidance on evaluation.

**Whether to test.** Test cases suit skills whose outputs can be checked objectively, with file transforms, data extraction, code generation and fixed workflow steps given as examples. Skills judged subjectively, such as those for writing style or art, often do without them. Claude proposes a default based on the skill type and leaves the choice to the user. A person who prefers to skip evaluations can work informally with Claude, while someone arriving with a draft can begin at the eval/iterate stage.

**During the runs.** Test prompts run in the background. Meanwhile Claude drafts quantitative evals, meaning numerical checks of the results, if there are none. Existing evals can be used unchanged or modified where Claude thinks something should change. Claude then explains the evals, new or old, to the user.

**Showing results.** Claude uses the `eval-viewer/generate_review.py` script to put the results in front of the user, who can also look at the quantitative metrics.

**Vocabulary.** Users range from newcomers opening a terminal to the fairly computer-literate, so Claude is told to watch context cues when choosing words. The defaults are these:

- "Evaluation" and "benchmark" are borderline but acceptable.
- "JSON" and "assertion" require serious cues of familiarity before Claude uses them unexplained.
- A short definition is fine whenever Claude is unsure that the user knows a term.